The Up key gained a recovery role in Claude Code 2.1.288: pressed on the empty prompt after Ctrl+C has cleared it, Up brings the draft back, including pasted text and images. The agents view got two shortcuts in that release. Ctrl+F finds a session by name, and Alt+↑/↓ jumps between groups. Both shortcuts, along with rename, can be rebound in keybindings.json.